For a literature-themed walking tour app, a Java developer has been splitting Claude's free-text answer on line breaks to get novel titles, and the splitting breaks whenever the layout changes. Structured outputs replaces that parsing: the Claude Java SDK derives a JSON schema from a class and converts the reply into an instance of it. This request for Claude Opus 5.6 asks for a `BookList`:

```java
import com.anthropic.core.JsonSchemaLocalValidation;
// ...

static class BookList {
    public List<String> books;
}

void main() {
    StructuredMessageCreateParams<BookList> createParams = MessageCreateParams.builder()
        .model(Model.CLAUDE_OPUS_5_6)
        .maxTokens(2048)
        .outputConfig(BookList.class, JsonSchemaLocalValidation.NO)
        .addUserMessage("List some famous late twentieth century novels.")
        .build();
}
```

The builder yields `StructuredMessageCreateParams<BookList>`. The second argument to `outputConfig`, `JsonSchemaLocalValidation.NO`, switches off the schema check that the SDK would otherwise run locally, and is intended for compatibility issues. Validation by the API on receipt of the request remains in place.